**Our campaign briefs are sometimes pretty sparse. My worry is that Claude fills the holes with made-up copy and I only notice later. Any fix?**

Ask Claude to flag what's missing. The on-brand content prompt for Claude Cowork ends with this instruction:

```
note anywhere the brief was thin so I know what to fill
```

That line turns missing inputs into an explicit list. You get the gaps named for you instead of invented copy that you would have to hunt down later across the blog post, landing page, emails and ads. Include it in the same prompt that requests the content set, then work through the list and supply what the brief lacked.